**After a model switch, reasoning looks different**

Moving an application from one Claude model to another can change how reasoning behaves even when the request body stays identical. On some models thinking stays off until it is requested, and whether a response carries readable reasoning text by default varies by model. Certain restrictions come with thinking too: adaptive thinking, where Claude skips reasoning on requests it can answer directly, accepts no `budget_tokens`, and effort is set in its place. The Claude API request field that governs this behavior is `thinking`, and putting `"display": "summarized"` inside it asks for summary text.